**Q: I've always assumed Anthropic's finance plugins for Claude are closed source, something you can install but never look inside. True?**

No, they're open source. Anthropic publishes its financial services plugins for Claude in a GitHub repository. Its guide to Claude for the financial industry lists this as the "Open-source financial services plugins repository" and describes it as the GitHub repo where Anthropic publishes the finance plugins covered in that guide. If you want to look inside the plugins, that repository is the place to go. For help getting them running, the finance tutorials on Claude.com include step-by-step guidance on installing the financial services plugins.